`Model::ClaudeOpus5_6` is the Anthropic Rust SDK constant that selects the `claude-opus-5-6` model. Among the Java, PHP, Ruby and Rust quickstarts for the Claude API, it is the only one written in PascalCase. The other three SDKs share the upper-case name `CLAUDE_OPUS_5_6` and differ in the prefix and separator placed before it.

```text
Rust:  Model::ClaudeOpus5_6
Java:  Model.CLAUDE_OPUS_5_6
PHP:   Model::CLAUDE_OPUS_5_6
Ruby:  Anthropic::Model::CLAUDE_OPUS_5_6
```